**`error.details.error_code` on message thread errors**

`error.details.error_code` names the failure when the Claude API rejects a Messages API request that uses a message thread. Message threads are a beta feature (header `message-threads-2026-08-12`) that keeps a conversation on the server through the `thread` parameter. The API returns these coded errors before the model runs. The request uses no tokens, and neither the thread nor its expiry time changes. The 400 errors have `error.type` set to `invalid_request_error`, and the 404 error has `not_found_error`.

```json
{
  "type": "error",
  "error": {
    "type": "invalid_request_error",
    "message": "thread: a maximum of 4 blocks with cache_control may be provided when `thread` is set. Found 5.",
    "details": {
      "error_code": "thread_unsupported_request",
      "unsupported": ["cache_control"]
    }
  },
  "request_id": "req_011CSHoEeqs5C35K2UUqR7Fy"
}
```